`client.Organization.PluginMarketplaces` in the Anthropic Go SDK includes `Get`, `Update` and `List` for an organization's plugin marketplaces. `Get` (GET) and `Update` (POST) take a marketplace ID string, use /v1/organizations/plugin_marketplaces/{marketplace_id} and return `*anthropic.PluginMarketplace`. `List` calls GET /v1/organizations/plugin_marketplaces and returns `*pagination.PageCursor[anthropic.PluginMarketplace]`. Every method has its own params type.

```go
client.Organization.PluginMarketplaces.Get(ctx context.Context, marketplaceID string, query anthropic.OrganizationPluginMarketplaceGetParams) (*anthropic.PluginMarketplace, error)
client.Organization.PluginMarketplaces.Update(ctx context.Context, marketplaceID string, body anthropic.OrganizationPluginMarketplaceUpdateParams) (*anthropic.PluginMarketplace, error)
client.Organization.PluginMarketplaces.List(ctx context.Context, query anthropic.OrganizationPluginMarketplaceListParams) (*pagination.PageCursor[anthropic.PluginMarketplace], error)
```